**`tables.py`, `results/`, `prompts/`, `ci/` and `tests/` in pr-review-crew**

`tables.py` and `results/` hold the measured tables for the pr-review-crew quickstart in anthropics/claude-quickstarts, and one command prints them:

```bash
python tables.py
```

Three other folders support the crew of Claude review agents. `prompts/` contains each agent's prompt. `ci/` contains the workflow and the code that the workflow runs on GitHub. `tests/` contains offline tests, which make no model call.